"Can we just flip a setting?" asks the lead of a team whose Claude API agent audits restaurant menus for pricing errors, fetching supplier prices through several tool calls. The idea is to fetch everything beforehand and send each audit as one discounted, non-urgent request.

That is flattening a tool loop for batch processing, whose requests are single-shot. In the Anthropic cookbook's worked example, the flattened batch ran at roughly half the interactive configuration's cost. It is an architecture decision rather than a parameter, though. It changes how the model reasons, and in that example the flattened run held its pass rate less firmly. Cache hits inside a concurrent batch are also best-effort.

The cookbook figure is directional, so the team should compare both designs on its own evaluation set, reading pass rate alongside cost per completed audit.